**Different agents for threads and for workflow runs**

A research lead in Claude Managed Agents (beta) can roster both a cheap worker and copies of itself for subagent threads while listing the worker alone for workflow runs. The split is possible because the `multiagent_20261001` block repeats `predefined_agents` and `inline_agents` under each of `subagents` and `workflows`. With the Python SDK, where `worker` was created earlier, the lead's value reads:

```python
multiagent={"type": "multiagent_20261001",
            "subagents": {"type": "enabled", "predefined_agents": [worker.id, {"type": "self"}],
                          "inline_agents": {"type": "disabled"}},
            "workflows": {"type": "enabled", "predefined_agents": [worker.id],
                          "inline_agents": {"type": "disabled"}}}
```